A developer maintains a live captioning tool that streams Claude's replies through a hand-written HTTP layer against the Claude API. The company is moving the tool into a Google Cloud project, and the developer has blocked out a week to rewrite the JSON builder and the stream parser.

On Claude Models on Google Cloud (Anthropic managed), the Anthropic-operated Claude API reached through a Google Cloud project, that rewrite isn't needed. Request bodies, streaming and responses are the same as the Claude API's. The `anthropic-version` and `anthropic-beta` headers carry over as well. The URL differs: requests go to the host `claude.googleapis.com`. Authentication also changes, since the platform uses Google credentials. Raw HTTP calls send `Authorization: Bearer <Google access token>` and omit `x-api-key`. The captioning tool keeps its payload and parsing code and changes its address and authentication.